**Keeping Claude Tag out of requests the team answers itself**

Leaving off the `@Claude` mention does not guarantee silence in a Slack request channel, because Claude Tag also reads posts that didn't tag it and chooses to reply to some. A team that wants certain kinds of request left untouched needs to spell those out just as clearly as its standard answers. The place to write both lists is the **Channel instructions** field on the channel's Configure page.